# Troubleshooting: Claude Tag isn't using a new Google Cloud connection

**Symptom:** An admin connected a Google Cloud identity, which lets Claude call Google APIs through workload identity federation, but Claude doesn't use it in a Slack channel or its requests are refused.

**The bundle applies nowhere.** Clicking **Connect identity** puts the connection in the access bundle chosen in the dialog, and Claude uses the identity only in channels where that bundle applies. A bundle created in the connect dialog has no places until you choose them. Channels with guests and Slack Connect channels also have their own limits.

**The thread predates the connection.** New threads get the connection automatically. In a thread that was already running, ask Claude to use Google Cloud. If that fails, send this in the thread:

```text
@Claude !restart
```

Claude continues from a fresh session that has your organization's current configuration.

**Claude wasn't told the purpose.** Add a line to the scope's custom instructions, for example:

```text
Use the Cloud Storage JSON API at storage.googleapis.com to read the bucket example-reports. Google Cloud access is already set up.
```

**A wildcard misses the host.** An entry like `*.storage.googleapis.com`, with the wildcard as its leftmost label, covers subdomains only and doesn't match `storage.googleapis.com`. Add the bare name in the **Edit connection** dialog, which opens from the connection's row on the **Claude's connectors** tab.

**The client library speaks gRPC.** While **Block requests that mint new credentials** is selected, as it is by default, gRPC calls are refused. For client libraries such as Spanner, Bigtable, Firestore, and Pub/Sub, state in the custom instructions that Claude should use the REST transport.